Which key a developer needs for usage and cost reporting follows from the Claude product that the organization uses. Claude Enterprise (claude.ai) organizations authenticate with an Analytics API key. Claude Console (Claude Platform) organizations authenticate with an Admin API credential, such as an Admin API key of the form `sk-ant-admin01-...`. One API is open to both types of organization, each with its own credential: the Usage and Cost Analytics API, currently in beta.